# Walk-through: an Inference hooks server goes down

Suppose a Claude Enterprise organization runs Inference hooks, which ask its AI security server to allow or deny each governed request before inference. The organization has left the verdict timeout at its default of 5 seconds. One morning the server's host starts to fail.

**Before the fault.** The server answers each request inside the timeout with a short JSON verdict. It sends `{"action": "allow"}` to let inference proceed, or a deny whose `deny_reason` field holds the text for the user.

**The server slows.** Some answers now take longer than 5 seconds. A request with no verdict in time falls to the organization's failure handling setting, which has two options: block the request, or allow it to proceed without inspection.

**The server errors, then disappears.** Error responses and an unreachable endpoint are treated like the timeouts, so the same setting decides. If it says block, users are stopped. If it says allow, their requests reach the model unchecked.

**The failures persist.** Sustained failures attributable to the server trip a circuit breaker. From that point Anthropic stops contacting the endpoint and applies the failure handling choice to every request.

**The effect is organization-wide.** Hooks run on Anthropic's servers, after a request leaves the client, and apply uniformly to governed requests in all the organization's Claude products. There is no hook component on user devices to restart.

**The team repairs the host.** The breaker can reset automatically when the server returns verdicts again.

In this example, the one setting determined the user experience at three stages: for late answers, for errors and unreachability, and for the whole period when the breaker was tripped.